**How Claude Desktop reports a host key that it won't accept**

When a machine presents an SSH host key (its identifying key) and Claude Desktop declines to accept it, the key needs checking before you connect again. Desktop reports this situation in several wordings:

* `SSH host key verification failed` or `Host denied (verification failed)`
* `<host>’s host key has changed` or `<host>’s host key is not trusted`, with the machine's name in place of `<host>`
* `Host key changed` or `Host key changed or not trusted`

All six point to the same event, a refused host key.